# Working with files through the MCP Filesystem Server in Claude Desktop

The Model Context Protocol (MCP) lets an AI application use tools supplied by separate programs called servers. The Filesystem Server is a local MCP server: it runs on your own computer and gives Claude Desktop tools for reading, creating, moving, renaming and searching files inside the directories listed in its configuration.

After the server is connected, you operate it by writing ordinary requests in the conversation. Three examples show the range:

- "Can you write a poem and save it to my desktop?" leads Claude to compose the poem and create a new text file on the desktop.
- "What work-related files are in my downloads folder?" leads Claude to scan the downloads folder and identify the work-related documents.
- "Please organize all images on my desktop into a new folder called 'Images'" leads Claude to create that folder and move the image files into it.

None of these actions happens unannounced. Before any file system operation is executed, Claude asks for your approval in Claude Desktop. Read each request carefully before you approve it. If the proposed action makes you uncomfortable, you can always deny it. The review matters because the server runs with your user account's permissions and can carry out any file operation that you could carry out by hand.

File access is only one capability that an MCP server can add. To find servers other than the Filesystem Server, browse the ones published to the MCP Registry at https://registry.modelcontextprotocol.io/.